**Does accessfy-auditor re-check the page after changing code, or does it fix once and stop?**

It checks again. Within the Accessfy Accessibility Checker – WCAG 2.2 plugin from the Claude marketplace, `accessfy-auditor` runs what the listing calls "a full accessibility check-and-fix loop" with Accessfy, working on a page together with its source code. The loop has four steps. First it checks the page, then it reads the evidence, next it fixes the code, and finally it checks the page again. WCAG 2.2, named in the plugin's title, is the version of the Web Content Accessibility Guidelines that the plugin tests against.